**classic-scopes.md in the Zoom plugin**

`skills/oauth/references/classic-scopes.md` is a reference file in the partner-built Zoom plugin for Claude, which lives under `partner-built/zoom-plugin` in Anthropic's GitHub repository anthropics/knowledge-work-plugins. Titled "Classic OAuth Scopes", it lists Zoom's classic OAuth scopes (the named permissions a Zoom app is granted) by product area. Each entry gives the scope name, a one-line description and the associated APIs. The file credits its content to https://developers.zoom.us/docs/integrations/oauth-scopes/.